**The Comparable Companies Table in an Initiation Report**

Trading comparables value a company by the multiples at which similar listed companies trade. The initiating-coverage skill, part of the equity-research vertical plugin in Anthropic's anthropics/financial-services GitHub repository, includes a report template that fixes how this analysis is laid out. The figure is titled "Comparable Companies Analysis", and the template marks its format as critical: the table must have two parts.

Part 1 holds individual company data, one row per company. The peers come first, and the company being covered takes the last row. Reading across, the columns give the company name, ticker and market cap in billions of dollars, then EV/Revenue for two estimate years, EV/EBITDA for the same two years, revenue growth and EBITDA margin. EV is enterprise value, and EBITDA is earnings before interest, taxes, depreciation and amortization. The template labels the two estimate years 2024E and 2025E.

Part 2 is a statistical summary that reports five rows under the same numeric columns:

1. Max
2. 75th Percentile
3. Median
4. 25th Percentile
5. Min

Below the summary sits an attribution line naming where the data came from, with a placeholder for the research firm:

```
Source: FactSet, company filings, [Firm Name] estimates.
```

An "Implied Valuation" follows the table. It is a calculation that shows the peer multiples applied to the covered company's own metrics, which turns the peer data into a value for the company that the report initiates on.